**The verb-noun-context naming format (email-agent demo)**

Verb-noun-context is the naming format recommended for action templates in the email-agent demo of the anthropics/claude-agent-sdk-demos repository. Action templates are the TypeScript definitions behind the demo's one-click chat buttons. The Actions Specification (v2) lists this advice under descriptive naming and asks for specific names. Its three examples are `forward-bugs-to-engineering`, `archive-old-newsletters` and `summarize-ceo-weekly-updates`, each of which opens with the verb for the operation that it performs.